**Q: A colleague says `low` effort is only for throwaway tests and shouldn't face real customers. Our support agent runs Claude Haiku 5.5, mostly answering chat messages and making brief tool calls. Is she right?**

Not for that workload. On Claude Haiku 5.5, `low` is the effort level that gives the fastest responses, and it suits exactly the two things your customer support agent does: chat and short tool tasks. A quick request to a quote-generation tool in the middle of a conversation is a typical example. Note the scope of that fit, which covers chat and short tool work. For the most complex support scenarios, those needing deep reasoning over long, multistep conversations, Claude Opus 5.6 is the model described as suited to the job.